# Questions from a team moving skills to an MCP server for Claude Code

A team has a Claude Code plugin and now wants its Model Context Protocol (MCP) server to serve skills. A skill shipped in the plugin is a plugin skill; one served by the server is an MCP skill.

**Can we keep a copy in the plugin as well?**
Give each skill one location. When both have it, the skill can be listed twice. With a plugin called `my-plugin`, a server added as `docs`, and a `pdf` skill in each, `my-plugin:pdf` and `docs:pdf` can both be visible to users and to Claude.

**Will every skill work after the move?**
No. The `allowed-tools` field and `!` commands are usable in a plugin skill but not in an MCP skill, so skills that need either one stay in the plugin.

**We moved one and it doesn't show up. Where do we start?**
Check the supported setups, approval, and the log from `claude --debug=mcp`. Then run `/status`. A **Features** row naming a variable such as `DISABLE_TELEMETRY` tells you to unset that variable, which turns feature flag fetching on, and to restart Claude Code afterward.

**Typing the skill's command returned `Unknown command`. Is it broken?**
Send it a second time. Resending is also the remedy when Claude handles the command as plain text.

**A prompt says `Claude Code could not read whether your organization limits this connector`. What now?**
Restart Claude Code.